After a pilot project, an operations manager named Noor deletes the last remaining host from the list in the in-app configuration window of Claude Desktop on third-party (3P). The field now reads **None, except plugins’ hosts**, while a colleague's older installation shows **Allow none**. She asks whether the two machines are set differently.

Both labels describe the same state. Removing the last host from **Allowed egress hosts**, the egress allowlist `allowedEgressHosts` under **Capabilities**, leaves an empty list. The window shows it as **None, except plugins’ hosts**, or as **Allow none** before Claude Desktop 19.9903.0.

An empty list allows no host, with one exception: hosts that a plugin declares for its command-line tool in the sandbox of Claude's virtual machine stay reachable for that tool. If Noor meant to unset the key, she selects **Not set** now that the list is empty.